**Q: What are "sources of truth" in Anthropic's analytics agent stack, and are they ranked?**

In the agentic self-service analytics stack that Anthropic's data team described in June 2026, sources of truth are the reference surfaces the agent consults to navigate the data warehouse. They turn a stakeholder's phrase such as "weekly active users" into a specific, governed entity in the data model. The team lists four, roughly in descending order of trust:

1. The semantic layer, meaning the compiled metric and dimension definitions.
2. Lineage and the transformation graph.
3. The query corpus, meaning historical SQL from dashboards, notebooks and prior analyses.
4. Business context.

This layer is meant to reduce concept-to-entity ambiguity, where the agent cannot pick the correct fields from many viable options.